**Q: What is `between_tools`? I found it in a colleague's Claude Sonnet 5.5 config where I expected `disabled`.**

It is how thinking gets turned off on Claude Sonnet 5.5. That model returns a 400 for `thinking: {type: "disabled"}`, so your colleague used the supported setting:

```
thinking: {type: "between_tools"}
```

Send it at effort `high` or below. Since `high` is the default effort on Claude Sonnet 5.5, a request that doesn't set effort already meets the condition. Don't "fix" the config back to `disabled`, and don't carry it forward blindly either: on Claude Sonnet 5.6, thinking can't be turned off and `between_tools` returns a 400.